**Designer here, barely a coder. Half my mockups are WebP and a few are GIFs. Must I convert them all to JPEG before uploading for Claude?**

No conversion is needed. For image analysis and visual tasks, the Claude Files API takes four image MIME types: `image/jpeg`, `image/png`, `image/gif` and `image/webp`. Your WebP and GIF mockups are both on that list, and images are supported on all current Claude models.

Each upload returns an ID. Put that ID in an `image` content block of a Messages API request:

```json
{
  "type": "image",
  "source": {
    "type": "file",
    "file_id": "file_011CPMxVD3fHLUhvTqtsQA5w"
  }
}
```

The block has the same shape for all four formats. Replace the sample `file_id` with the one from your own upload.